Sessions routed through a cloud provider such as Amazon Bedrock, through a Claude apps gateway, or through a custom `ANTHROPIC_BASE_URL` don't qualify for the HIPAA configuration available on Claude Enterprise plans. Claude Code makes these routes visible. Run `claude`, enter `/status`, and look at the **Status** tab. A cloud provider or a Claude apps gateway is the only thing that produces the `API provider` line, and a set `ANTHROPIC_BASE_URL` is the only thing that produces the `Anthropic base URL` line. Seeing one of them marks the computer's connection as ineligible.